**Troubleshooting an eval hill-climbing directory**

These entries apply to the working directory of the `/claude-api hillclimb` workflow, where a Claude-powered app is changed and re-evaluated round by round. `_state.json` holds the loop state and report config.

**You want to update `harness_sha` after touching the harness.** Leave the value alone. The eval runner writes it on `--approve-harness`, and manual edits are never allowed. The files concerned are listed separately:

```json
"harness_paths": ["eval/run-eval.mjs", "eval/grade.mjs"]
```

**A custom model needs rates.** Add it to `prices`, which maps the model name to input and output rates:

```json
"prices": { "my-custom-model": {"in": 2.0, "out": 8.0} }
```

**Cost and latency need labels and units.** Declare them:

```json
"perf_fields": [
  {"id": "cost_usd",  "label": "Cost",    "unit": "$"},
  {"id": "latency_s", "label": "Latency", "unit": "s"}
]
```

**A resumed session doesn't know where the loop stood.** Read `current_round`, `reps` and `best`, for example `{"round": 1, "test_score": 0.70}`. The `goal` key, such as `{"target": "pass", "direction": "higher", "hold": ["cost_usd"]}`, restores the objective. `train_ids` and `test_ids` restore the split, and `approve_each_round` records the approval choice.

**The analyzer can't tell what behavior a change affected.** The analyzer reads the `traces/` transcript directories between rounds. Check that each round has its own directory and each rep (repeated run of a case) its own file. With both in place, it can compare `baseline/traces/case_17_rep0.json` with `v2/traces/case_17_rep0.json` directly.